**Opened yesterday's finished session hoping to replay the streaming chunks of a message. I can't find them. Am I missing a toggle?**

No toggle is missing. In the Claude Console session viewer for Claude Managed Agents (beta), the Deltas view, which shows a message's event deltas, appears only for a message that streamed while the page was open. Messages that finished streaming before you loaded the page don't have it.

The raw events are still there. Open the Events tab of the Inspector side panel, which lists every raw event on the current thread in the order the server sent it, and select one to see its JSON. To view deltas, keep the session page open while a message streams. The viewer is available to Developers and Admins only.